Row summaries in Claude Code's agent view (research preview) are the status text shown for each background session. In v2.1.205 they began showing the session's own one-line report, truncated at 64 columns, instead of a raw tool invocation or a `done/total` count, and rows grouped by directory began opening with a colored state word. In v2.1.206 the 64-column limit went away: summaries began filling the row's remaining width and truncating only at the terminal's right edge.